**Step 1, "Lay the foundation," in Anthropic's Enterprise AI Transformation Guide for Retail**

"Lay the foundation" is the first step of Anthropic's Enterprise AI Transformation Guide for Retail. It holds that driving enterprise-wide AI transformation starts with proactive organizational groundwork. That groundwork has two parts. One is stakeholder alignment across merchandising, marketing, operations and technology teams. The other is a set of governance frameworks that cover customer data privacy and brand standards.